Generating guidelines, resolving open questions, saving the report or expanding the search are the four options a user is offered at the end of brand discovery in the Brand Voice plugin for Claude Cowork. They come after Claude presents a structured write-up of the sources, the brand elements, the conflicts and the open questions. That write-up is called the discovery report, and the `/brand-voice:discover-brand` command produces it.